Docs, Slides, and Design are Claude artifact templates, each suited to a different kind of shareable work. Docs makes living documents that you write with Claude and your team in real time. Slides makes presentations from your notes, reports, or the work already in your chat, and you can edit any slide directly and present without leaving Claude. Design makes visuals, mockups, prototypes, one-pagers, and landing pages. Designs and decks can use a design system, so new work picks up your colors, fonts, and components.